**Our logs are full of Claude Tag IDs like `capp_…`, `btgt_…`, `slch_…` and `slws_…`. How do I tell them apart? And I take it `slch_` is just the ID Slack shows me?**

The prefix identifies the object in the Claude Tag API (beta, Claude Enterprise organizations only):

| Prefix | Object |
|---|---|
| `capp_` | A Bundle, a named set of access for Claude |
| `btgt_` | A Bundle target, one attachment of a Bundle |
| `slch_` | A Slack channel |
| `slws_` | A Slack workspace |

Your assumption about `slch_` is wrong. A channel's `slch_` ID, such as `slch_011CZkZmRt4vNq8sHbYw2KdX`, isn't Slack's own ID for that channel. Look up the `slch_` ID first, and send that value as `slack_channel_id` when you attach a Bundle to the channel.